**Model choice in Claude Tag**

Claude Tag is Claude working inside Slack. Each reply it posts comes from one Claude model, and the person in the conversation picks that model by asking for it in plain language, just as they would hand Claude any other task. Every reply has a footer that names the model that handled it, which is how a user confirms that a switch took effect.

**Availability.** Model choice is part of Claude Tag, so it follows Claude Tag's plan rules. Team and Enterprise plans have it. Individual plans (Free, Pro, Max, or Ultra) do not, and neither do third-party deployments. On a supported plan, the models that a person can ask for depend on their organization.

**Switching in a thread.** The request goes in the thread itself, in the user's own words:

```text
@Claude switch to Claude Opus 5.5 for the rest of this thread.
```

This changes that one thread and nothing else. Someone who wants new threads in the channel to start on a different model sets a default model for the channel instead.

**Versions and families.** A request can name a specific version, such as Claude Opus 5.5, or a model family, such as Opus. With a family request like "use the latest Opus here", Claude moves to the newest model of that family that the organization offers. The user doesn't need to know the version number, and the footer of a later reply shows which version Claude selected.